An engineer building a research assistant wants Claude to open pages on only two approved sites. His system prompt says so, yet nothing in his code stops the browser from loading any address the model names.

In the beta browser toolset (`browser_toolset_20260801`) of the Anthropic TypeScript SDK, that check is the `urlPolicy` constructor option. Without it, the `navigate` tool goes unchecked. The function has the form `urlPolicy(ctx, url)`: returning nothing allows the navigation, and throwing `ToolError` refuses it.

```ts
const browser = new MyBrowser(backend, {
  urlPolicy: (_ctx, url) => {
    if (!isApproved(url)) throw new ToolError('blocked: not an allowed host');
  },
});
```

`MyBrowser` is his driver subclass and `isApproved` is his own check. That check receives the model's string untouched, with no trimming, no normalization and no scheme added, so it must handle those cases itself. The words `back`, `forward` and `reload` never reach the policy.